**Pre-launch checklist for an agent using regex tool search**

Use this list before shipping a Claude API agent built on `tool_search_tool_regex_20251119`, the built-in variant in which Claude searches deferred tools with Python regex patterns.

1. **One tool or more loads immediately.** The search tool itself carries no `defer_loading`. Deferring everything, search tool included, returns HTTP 400: "At least one tool must have defer_loading=false. All tools cannot be deferred."

2. **MCP tools are deferred in the right place.** Tools supplied through the MCP connector take the setting on their `mcp_toolset` entry: once in `default_config` for a whole server, or in `configs` for single tools.

3. **Examples stay on deferred tools.** Tool use examples work with tool search. When Claude discovers a deferred tool, the API expands its `input_examples` alongside the definition.

4. **Descriptions contain everyday keywords.** On models that support tool search, such as `claude-opus-5-5`, Claude searches with broad patterns like `".*weather.*"` and not exact matches. Four fields are searched: tool name, description, argument names and argument descriptions. Try likely patterns in Python against each one:

   ```python
   import re; re.search(r"your_pattern", "tool_name", re.IGNORECASE)
   ```

   Matching ignores case, so capitalization needs no cleanup.

5. **History passes through untouched.** Follow-up requests return the assistant's content unchanged, with its `server_tool_use` block (the search call) and `tool_search_tool_result` block (the outcome).

6. **The `tools` array is constant.** Each request resends the search tool plus all deferred definitions. The API expands `tool_reference` blocks throughout the history, so a tool found on turn one remains callable later with no new search.